Offering Claude Opus 5.6 or the Claude Fable models on Amazon Bedrock to end customers without Enterprise Frontier Safeguards (EFS) requires an account setting. The company serving those customers, known as the platform, changes the data retention mode of its AWS account in each Region it uses. The required mode is `aws_review`, applied with the AWS CLI as shown here for `us-east-1`:

```bash
aws bedrock put-account-data-retention --mode aws_review --region us-east-1
```